**Delete a Memory on Amazon Bedrock**

Delete a Memory is a beta endpoint of the Claude API on Amazon Bedrock. Each call removes one memory from a memory store, which is the container that holds memories. The HTTP method is `DELETE`, and the path identifies both the store and the memory:

```
DELETE /anthropic/v1/memory_stores/{memory_store_id}/memories/{memory_id}
```

The caller replaces the two placeholders in braces with the real IDs before sending the request.